A ceiling of 500-50,000 participants belongs to a Zoom webinar, while the lower range of 100-1000 belongs to a Zoom meeting. The role names differ too: the host appears in both formats, but webinars have panelists and attendees where meetings have co-hosts and participants. These figures and roles come from the "Webinar vs Meeting" table in the webinars reference of the `meeting-sdk` skill, part of the partner-built Zoom plugin in Anthropic's knowledge-work-plugins repository.